An IT technician at an architecture firm was asked to make Claude Code stop chopping long shell commands into pieces on Windows workstations. He added the option to his own `~/.claude/settings.json` as a trial and is unsure whether that location counts.

It doesn't. `disableWindowsBashCommandSplit` is allowed only in managed settings, the configuration an organization deploys, so it belongs in `managed-settings.json` or another managed source. It also requires Claude Code v2.1.319 or later.

```json
{
  "disableWindowsBashCommandSplit": true
}
```

The key is a Boolean with a default of `false`. With `true`, Claude Code passes a long Bash command to Git Bash as a single argument, where it can be truncated. With `false`, the key doesn't stop the split, and when Claude Code does split a long command, Git Bash reassembles it before running it.